`Params` is a public field on the beta tool runner in the Claude API Go SDK, and changing it adjusts the next request that the runner sends. It pairs with `NextMessage()` and `All()`, which step the runner so that your code can read each message. With these, a program inspects or validates the conversation while the runner still handles the tool use loop.